**I track output tokens and cache reads per task. Could a bigger Claude model ever come in under a smaller one on both?**

Yes, when the bigger model runs at a low effort setting. Anthropic saw this on its 478-problem SWE-bench Pro coding subset, comparing Claude Opus 5.5 at `low` with Claude Sonnet 5.5 at its default, `high`. Opus 5.5 produced a little over half of Sonnet 5.5's output tokens and a little over a third of its cache reads (prompt tokens served from the prompt cache).

The result belongs to that effort pairing. With Opus 5.5 back at its own default, `medium`, it did slightly more work per task than Sonnet 5.5. Token volume in these runs followed the effort level as well as the model.